**I've built a few agents already and I'd split the StockPilot agent differently from what the README lays out. Will Claude Code just push me back onto the official path?**

Its instructions say not to. The `.claude/CLAUDE.md` file in the StockPilot workshop (anthropics/cwc-workshops, agent-decomposition folder) states that "The README's table is one valid answer, not the only one." When a learner proposes a different decomposition of the inventory agent, Claude Code is told to engage with it on the merits by tracing what the evals would say. If your idea would work, it should say so and help you try it. If the idea wouldn't work, it should explain why, and the file specifically rules out answering with nothing more than "the README says...".